The repository's address and any remote host name go to Anthropic at two moments when you relocate a local Claude Code session from the desktop app: on opening the menu and on performing the move. The new project thread receives Claude's replies, your own messages with pasted content, and details like title, folder path, remote host, and tool names. Attachments can come along, except code and text files located in the session's folder. The menu option that performs this copy is **Move to project**, part of Projects, in public beta.